**Q: If a setting is in both the manifest and a user's attributes, which one does the Claude Office add-in use? And can I put any setting on a user that way?**

The add-in reads per-user extension attributes first and falls back to manifest parameters, so the per-user value wins.

What those attributes can hold is limited. On Anthropic's Entra app, which is the default when `graph_client_id` is unset, extension attributes carry only eight connection keys:

- gateway URL and gateway token
- Bedrock role and region
- GCP project and region
- Google OAuth client ID and client secret

Anything else that varies per user needs a bootstrap endpoint, an HTTPS service your organization builds. The `claude-for-msft-365-install` plugin covers the eight keys in `update-user-attrs.md`.